Seeing which quarters spike, where margins dip and how segments compare does not have to mean reading every row of a spreadsheet. In a Claude Academy example with a SaaS revenue model, customer counts got line trends, revenue got columns whose heights showed seasonality, margins got lines with high/low markers, and a separate column tracked growth from a baseline quarter. A user gets this by asking Claude to add sparklines or embed charts beside the key metrics.